Grace inherited a workflow that runs Claude on her team's pull requests through Azure. Two things puzzle her. Nothing visibly hands the Azure sign-in to Claude, and she isn't sure which model names she may put on the model line.

In the Claude Code GitHub Actions workflow for Microsoft Foundry, the Claude step takes no Azure credential input. The `azure/login` step signs in with the workflow's OpenID Connect (OIDC) token, which GitHub issues to the workflow. Claude Code then picks up those credentials through the Azure default credential chain.

The model is set through `claude_args` on the `anthropics/claude-code-action@v1` step:

```yaml
use_foundry: "true"
claude_args: '--model claude-sonnet-5'
```

The ID passed with `--model` has to match a Claude deployment in the Foundry resource. Before changing it, Grace checks which Claude deployments exist in her team's resource and uses a matching ID.